**How to Write a Zod Input Schema for an MCP Search Tool**

These steps follow the sample tool `example_search_users` in the Node/TypeScript MCP Server Implementation Guide, part of the mcp-builder skill in Anthropic's anthropics/skills repository. That guide is for projects already on v1 of `@modelcontextprotocol/sdk`. Zod is a library for runtime type validation.

1. **Bound the string input.** Chain `.min()` and `.max()` onto `z.string()`, passing a custom error message as the second argument. The sample accepts queries from 2 to 200 characters.
2. **Add pagination fields.** Make `limit` an integer from 1 to 100 that defaults to 20, and `offset` an integer of at least 0 that defaults to 0.
3. **Offer an output format.** Define `response_format` with `z.nativeEnum(ResponseFormat)` and default it to Markdown. The value 'markdown' is for people to read, and 'json' is for machines.
4. **Describe every field** with `.describe(...)`.
5. **Close the object with `.strict()`**, which forbids extra fields.

```typescript
enum ResponseFormat {
  MARKDOWN = "markdown",
  JSON = "json"
}

const UserSearchInputSchema = z.object({
  query: z.string()
    .min(2, "Query must be at least 2 characters")
    .max(200, "Query must not exceed 200 characters")
    .describe("Search string to match against names/emails"),
  limit: z.number().int().min(1).max(100).default(20)
    .describe("Maximum results to return"),
  offset: z.number().int().min(0).default(0)
    .describe("Number of results to skip for pagination"),
  response_format: z.nativeEnum(ResponseFormat)
    .default(ResponseFormat.MARKDOWN)
    .describe("Output format: 'markdown' for human-readable or 'json' for machine-readable")
}).strict();
```

6. **Derive the handler's type** with `type UserSearchInput = z.infer<typeof UserSearchInputSchema>;` and declare the handler as `async (params: UserSearchInput) => {...}`.
7. **Pass the schema object itself** in the `registerTool` config as `inputSchema: UserSearchInputSchema`. Validation happens through this schema, so the handler can put `params.query`, `params.limit` and `params.offset` straight into its API request.